"Model IDs and versioning" and "Model deprecations" are separate Claude Platform pages with separate jobs. The first, at https://platform.claude.com/docs/en/about-claude/models/model-ids-and-versions, explains how model IDs, aliases and pinned snapshots work. The second, at https://platform.claude.com/docs/en/about-claude/model-deprecations, gives lifecycle status and retirement commitments for every Claude model. Applied to Claude Sonnet 5.5, one page concerns how an ID like `claude-sonnet-5-5` works, and the other concerns facts like its Active (legacy) status.